At an architecture practice, some staff run their tasks in Cowork while others stick to chat. Owen, the practice's Primary Owner on a Claude Enterprise plan, wants feedback only from the people working in Cowork this month, and from everyone next month.

Surveys in Claude let him choose where the questions appear. While creating a survey under Analytics > Surveys, he picks one of three placements: Cowork, Chat, or both. For this month's survey he selects Cowork, where the survey card shows up between tasks. For next month's he selects both, so chat users also get the card, after a reply. The results show the split between Cowork and chat responses.

This is a beta feature for Enterprise plans, and it isn't usable during the beta by organizations with customer-managed encryption keys (CMEK).